An explanation of why a product metric moved rests on two visuals: one comparing before and after, and one splitting the metric by segment. To get just those from Claude Cowork and avoid receiving a dashboard's worth of charts, state a number in the request. Claude Academy's metrics narrative prompt sets this chart limit by asking for "the two charts that prove it."